**Questions and answers about Papermark for Claude**

**Where is the plugin listed, and what does it do?**
Papermark appears among the plugins in the Claude marketplace, at claude.com/marketplace/plugins/papermark. It connects Claude to a user's Papermark account content so that data rooms (Papermark's workspaces for deal documents) and tracked documents can be managed from Claude.

**Which certifications does Papermark claim?**
Its marketplace listing states that Papermark is SOC 2 Type II certified and ISO 27001 certified.

**Which tools deal with individual documents?**
Two tools are named for the document itself, `get_document` and `delete_document`. Two more are named for versions: `add_document_version` and `get_document_version`.

**Does the plugin have folder tools?**
Yes. The tools `create_folder`, `get_folder` and `delete_folder` cover creating, retrieving and deleting folders.

**What analytics tools are included?**
The listing names four. They are `get_document_analytics` for documents, `get_dataroom_analytics` for data rooms, `get_link_analytics` for links and `get_view_analytics` for views.

**Is there a tool about the people who visit?**
The Papermark plugin's tool list includes `get_visitor`.

**Which tools relate to one tracked document?**
Going by their names, `get_document` concerns the document, `get_document_version` concerns one of its versions, and `get_document_analytics` concerns its analytics.